Someone moving from a partner-operated cloud to calling Anthropic directly may look for the geographic endpoint types they knew: regional endpoints on Amazon Bedrock, or multi-region and regional endpoints on Claude Models on Google Cloud (Google managed). Those endpoint types, and their 10 percent premium over global endpoints, belong to the partner platforms. Direct access is the first-party Claude API, where the default is global and geographic control falls under a separate set of data residency options with separate data residency pricing.